**Where lenient validation stops**

Lenient validation in Agent Skills means warning about issues in a `SKILL.md` file and loading the skill when possible, but two errors fall outside that leniency. If the `description` is missing or empty, the client skips the skill and logs the error, since a description is essential for disclosure, the step that tells the model which skills exist. If the YAML frontmatter is completely unparseable, the client likewise skips the skill and logs the error.